A grant-writing platform for nonprofits has confirmed the problem: its Claude Fable 5.2 agent sends even small lookups to helper agents, and delegation lines in the prompts and skills have already been reviewed. The developer now faces a blank editor and asks what the helper tool's new description should contain.

A subagent tool description meant to curb delegation by Claude Fable 5.2 does three jobs:

1. It states what a subagent adds to the cost of a session.
2. It says when delegation is worth it and when it isn't.
3. It tells the model how to brief a subagent that it starts.

The developer adapts the text to the platform's requirements, including when it tells the model to delegate. The new description ships to new conversations only, since changing `tools` on a resumed conversation can produce a 400 error.